**Code review: a scheduled Claude Agent SDK runner in Python**

The draft below runs an unattended repository review. The comments compare it with the runner in the Claude Cookbook recipe "Build a scheduled repository reviewer".

```python
async for message in query(prompt=prompt, options=options):
    match message:
        case AssistantMessage(content=blocks):
            for block in blocks:
                match block:
                    case TextBlock(text=text):
                        print(text)
        case ResultMessage() as result:
            outcome.payload = result.structured_output
print("review done")
```

**Uncapped printing.** A single long reply can swamp the scheduled log. The recipe strips each text block, skips empty ones, and prints the rest through a length-capping helper named `clip`. It also adds `case ToolUseBlock(name=tool_name):` to record which tools the agent attempted.

**Too little kept from the result.** Record the other outcome fields, and accept the payload only in dictionary form:

```python
outcome.session_id = result.session_id
outcome.subtype = result.subtype
outcome.num_turns = result.num_turns
outcome.total_cost_usd = result.total_cost_usd
outcome.denials = len(result.permission_denials or [])
if isinstance(result.structured_output, dict):
    outcome.payload = result.structured_output
```

**No failure marker.** Exceeding `max_turns` or `max_budget_usd` raises `ResultError`. Wrap the call in `except ResultError as exc:` and print one `REVIEW-CYCLE-INCOMPLETE` line with the stage, `exc.subtype`, `exc.terminal_reason` and the cost from `(exc.data or {}).get("total_cost_usd")`. Then re-raise, so the run halts before any success line. A killed CLI process or a connection that never opens raises a different exception type, which escapes this catch and prints no failure line.

**Unconditional success message.** The absence of an exception does not prove completion. Treat the run as incomplete when `subtype` is not `"success"`, `session_id` is `None`, or the payload is empty. For a first run, the recipe prints `REVIEW-CYCLE-INCOMPLETE` and raises `RuntimeError`, because no session exists to resume.